# Annotated session: retiring a Kubernetes Secret that holds a leaked tunnel token

The engineer in this session runs a Claude Enterprise MCP tunnel on Helm, under the name `mcp-tunnel`, and stores the connect token without a secrets tool. An install with another name uses that name in place of `mcp-tunnel`. The Owner has already revoked the leaked token and sent a new one.

**Before any command.** The engineer copies the value of `tunnel.connectTokenSecret` from `values.yaml`. That name identifies the Secret to delete at the end.

**Create the Secret.**

```bash
(
  printf 'Connect token: '; read -rs TOKEN; echo
  [ -n "$TOKEN" ] && printf %s "$TOKEN" |
    kubectl -n mcp-tunnel create secret generic "tunnel-connect-$(date +%Y%m%d%H%M)" \
      --from-file=connect-token=/dev/stdin
)
```

The name carries a timestamp, and the token lands under the key `connect-token`. An empty entry fails the `[ -n "$TOKEN" ]` test, so nothing is created. On success, `kubectl` prints the new name.

**Switch.** The printed name goes into `tunnel.connectTokenSecret`. The engineer applies the change and waits until the old pods are gone and each new pod is Ready, meaning connected to Anthropic. From here on, the old name and any revision that contains it are off limits, because that Secret holds the leaked token.

**Ask the pods.**

```bash
kubectl -n mcp-tunnel get pods -l app.kubernetes.io/instance=mcp-tunnel,app.kubernetes.io/component=gateway \
  -o jsonpath='{..env[?(@.name=="TUNNEL_TOKEN")].valueFrom.secretKeyRef.name}'
```

The output lists the Secret behind `TUNNEL_TOKEN` in each gateway pod. The engineer proceeds only because the new name appears alone.

**Clean up.** The recorded Secret is deleted. The Secret called `mcp-tunnel` stays.